**If the Claude API accepts my JSON Schema, is every rule in it being applied?**
*I always assumed anything unsupported would throw, so I dropped my validation layer.*

Put part of it back. Structured outputs, the Claude API feature that constrains a response to a JSON Schema, handles unsupported schema content in two ways. Most unsupported features are refused with a 400 error that carries details. A small group of keywords passes silently and is never enforced.

`minLength` and `maxLength` belong to that silent group. A schema that caps a product title at 60 characters is accepted, yet a longer title can still come back, so measure string lengths in your application after parsing. Some schema rules and limits differ on Claude 5.5 and earlier models.